"Something went wrong" is all that a fitness-coaching app logs when a call to Claude fails. The on-call developer cannot tell whether the app sent too many requests or the service was busy, and has begun matching error text with regular expressions.

The Anthropic Ruby SDK for the Claude API provides a field for this. `Anthropic::Errors::APIStatusError` exposes `.type` for programmatic error classification, and it returns Symbols such as `:rate_limit_error` or `:overloaded_error`. Those two are examples, so an `else` branch should handle the rest.

```ruby
begin
  client.messages.create(
    model: :"claude-opus-5-6",
    max_tokens: 16000,
    messages: [{ role: "user", content: "Plan a 20-minute workout" }]
  )
rescue Anthropic::Errors::APIStatusError => e
  case e.type
  when :rate_limit_error then puts "Rate limited"
  when :overloaded_error then puts "Overloaded"
  else puts "Other error: #{e.type}"
  end
end
```